Claude for Financial Services, Anthropic's offering for banks, insurers, asset and wealth managers, and fintech firms, has three main deployment routes. The first is ready-made apps, such as Claude Enterprise and Claude for Microsoft 365. The second is Claude Code, meant for engineering teams, including those updating legacy systems. The third is the API, used for building Claude into a firm's own trading, risk, KYC (know your customer), and underwriting systems.